SIGTERM starts a fixed shutdown sequence in a non-interactive Claude Code run (`claude -p`). Claude Code terminates the process tree of any Bash command that is still running and records the command as killed in the session. It then runs `SessionEnd` hooks and exits. While exiting, Claude Code starts no new tool call, sends no new model request, and runs no hook other than `SessionEnd`.